# Decision guide: matching Claude review and automation to your code host

Where your repositories live, and how much custom behavior you want, determine which Claude option fits. The starting point is Code Review for Claude Code, which analyzes GitHub pull requests and leaves inline comments about logic errors, security vulnerabilities, broken edge cases and regressions. Team and Enterprise plans can use it, except for organizations that have zero data retention enabled.

| Your situation | What to use |
| --- | --- |
| Repositories on github.com | Code Review, with the standard setup in organization settings |
| Repositories on self-hosted GitHub Enterprise Server (GHES) | Code Review, through its separate GHES setup flow |
| GitHub Enterprise Cloud with data residency (.ghe.com) | Code Review, which supports this product too |
| Custom automation beyond Code Review | Claude in your own GitHub Actions workflows |
| GitLab pipelines | The self-hosted Claude integration for GitLab CI/CD |

**Two similar GitHub names.** GitHub Enterprise Server is the edition that an organization hosts itself. GitHub Enterprise Cloud with data residency, recognizable by its .ghe.com domain, is a different product. Both work with Code Review, so the distinction matters for identifying what you have, not for whether you are covered. A GHES team should skip the github.com steps, since its setup is separate.

**When review is not the whole job.** Code Review comments on pull requests and neither approves nor blocks them. A team that wants automation of its own design can run Claude inside GitHub Actions workflows that it writes.

**When the pipelines are on GitLab.** Claude has an integration for GitLab CI/CD, and that integration is self-hosted.